The `status` field of a `tool_result` block, part of async tools on the Claude Messages API, takes three values: `running`, `completed` and `failed`. Of these, `running` says that the call is still in progress and accepts more results, so your application can send the output later. The other two mean the call has ended. In batch processing, a `tool_result` block can't have a `status` field at all.